**Workflows and agents**

Workflows and agents are two strategies for handling complex, multi-step processes in applications built with Claude. Both apply when a task can't be completed in a single request. A workflow runs a series of calls to Claude through steps that were decided in advance. An agent hands Claude a goal and a set of tools, and expects Claude to work out how to reach the goal with them.